Which accumulator a Java application needs depends on the client path that opened the Claude stream. Calls made with `client.messages()` pair with `MessageAccumulator`, the Claude Java SDK helper that turns stream events into a finished message. Once the streaming call moves to `client.beta().messages()`, swap that helper out, because the class meant for beta streams is `BetaMessageAccumulator`.